**Claude Mythos 5.2 is newer than 5.1, so surely its classifier refusals are listed everywhere that 5.1's are?**

That assumption fails on one platform. Amazon Bedrock lists Claude Mythos 5.1 for Messages API classifier refusals but not Claude Mythos 5.2. For 5.2, the cloud platforms that list the feature are Amazon Bedrock (bedrock-runtime), Claude Models on Google Cloud and Microsoft Foundry (hosted on Anthropic). It is absent from the lists for Amazon Bedrock, Claude Platform on AWS and Microsoft Foundry (hosted on Azure). The feature in question is the response you get when a safety classifier declines a request: HTTP 200, `stop_reason` equal to `refusal`, and either no answer or only part of one.